Reddit MCP Buddy is cross-platform. The plugin, which lets users browse Reddit directly in Claude Desktop, works on Windows, macOS and Linux according to its listing in the Claude marketplace on claude.com. The listing presents this support for three operating systems as one of its reasons for choosing the plugin.